**Briefing for administrators: Claude in Chrome on Team and Enterprise plans**

*Subject.* Claude in Chrome is Anthropic's Chrome extension that lets Claude read pages and click, type and fill forms in a user's browser.

*Organization-level controls.* On Team and Enterprise plans, admins decide whether the extension is on or off for the whole organization. They also set site allowlists and blocklists.

*User-level controls.* Individual users choose how closely to supervise Claude. A user can let Claude work through a task without approving each step. In that case a separate safety check reviews every action before Claude takes it on a page, looking both for risk and for instructions the site has hidden, and anything that seems off is surfaced to the user. A user who prefers more control can switch to Permissions Mode, in which access is granted one site at a time.

*Work to keep away from the extension.* Anthropic recommends against using Claude in Chrome for sensitive workflows. Its list covers banking, financial transactions, health records, password management, sensitive personal data and anything involving credentials the user wouldn't share. Anthropic suggests beginning with trusted sites and with workflows the user already knows well.

*Policy.* Use of the extension must comply with Anthropic's acceptable use policy. Claude in Chrome is a Google extension, and Anthropic states that its use of information received from Google APIs will adhere to the Chrome Web Store User Data Policy, the Limited Use requirements included.